Starting Claude Code background sessions in ultracode has to be arranged when you open agent view, the research-preview screen for managing them: run `claude agents --effort ultracode` from your shell. The dispatch input, where you type prompts for new sessions, doesn't accept `/effort ultracode`. For the regular effort levels, `low`, `medium`, `high`, `xhigh`, and `max`, the dispatch input does work, through the `/effort` command on Claude Code v2.1.299 or later:

```text
/effort high
```